**Choosing the prompt cache lifetime in C#**

*Claude prompt caching, C# SDK. Can I pick how long an entry lives, or is it fixed?*

You can pick. `CacheControlEphemeral`, the object that marks content for prompt caching in Anthropic's C# SDK, has an optional `Ttl` (time to live) property. The two settings are `Ttl.Ttl1h` for one hour and `Ttl.Ttl5m` for five minutes. This system block asks for the one-hour lifetime:

```csharp
System = new List<TextBlockParam> {
    new() {
        Text = longSystemPrompt,
        CacheControl = new CacheControlEphemeral { Ttl = Ttl.Ttl1h },
    },
},
```

The short form is `new() { Ttl = Ttl.Ttl1h }`. Because the property is optional, a plain `new CacheControlEphemeral()` is also valid.